**Deploying a managed Claude Desktop configuration to Linux**

Where macOS uses Managed Preferences profiles and Windows uses registry policy, Claude Desktop on Linux reads its managed configuration from a JSON file. An administrator pushes the configuration to that file and gives it the ownership and permissions that Claude Desktop calls for. The path on each Linux device is:

```
/etc/claude-desktop/managed-settings.json
```